**Design note: retiring operator-only authentication without cutting off older customers**

*Context.* Our product bills Claude API usage to customers' own Claude organizations through Linked billing, which is in beta on Claude Platform. We want to turn off operator-only authentication, after which only customers' own access tokens can bill.

*Problem.* Some early customers approved just the deprecated scope `org:billing_attribution`. They received no token of their own, and we bill them solely as the operator service account, our back end's identity. Two events end billing for such a customer: their connection ends, or we turn off operator-only authentication. Making the switch today would therefore stop billing for this whole group.

*Plan.* We give these customers their own tokens first, in this order:

1. In the Claude Console, an admin opens the app's **Permissions** tab, enables `billing:attribution` under **Billing**, and enables **Offline access**.
2. We confirm that the app has a default workspace, which is where requests made with a customer's own access token run.
3. Each affected customer approves again, and our request asks for `billing:attribution offline_access`.
4. We turn off operator-only authentication only after the last affected customer has approved.

*How step 3 works.* "Approve again" means repeating the approval that the customer went through when they first linked. We reuse the user profile they already have, and we do not unlink them beforehand.

*Irreversible action.* While on the **Permissions** tab in step 1, the admin leaves `org:billing_attribution` as it is. Once that scope is removed from the app, it cannot be added back, so removal is a separate decision outside this plan.

*Timing.* For a few minutes after an app's scopes change, `auth.claude.com` refuses pushed authorization requests with `invalid_scope` until the change reaches it. We wait and resend when that happens.